Command output goes back to Claude labeled with the `id` of the call that produced it. With the Claude API bash tool in Python, you find those calls by checking content blocks for `type == "tool_use"` and `name == "bash"`, then execute each block's `input` `command` in your shell session. For every such block, build one entry, with the output under `content`:

```python
{"type": "tool_result", "tool_use_id": content.id, "content": result}
```

Send the full set together in the following `user` message. Each entry is a `tool_result` block, one per `tool_use` block.